A project tag, a beta feature of Claude Enterprise, is a label that an organization puts on a claude.ai project. An example is `cost_code` set to `CC-4410`. The label classifies Claude Enterprise usage and cost under a code that the organization already uses, and reports group usage and cost by project tag. Through the Admin API, the organization's own systems can set these labels on projects.